**Q: My agent in Claude Managed Agents asks a manager to approve each refund. I assumed the session just sits there until the manager clicks yes. Is that right?**

Not when the session uses async tools. In Claude Managed Agents (beta, header `managed-agents-2026-04-01`), async tools mean that the agent calls its tools from scripts, and the agent keeps working while a call waits on you. The request to your manager is one waiting call. If nothing else holds the refund back, the money can go out before anyone answers. Protect the refund step itself: set `always_ask` on the tool that performs the action, or check for the approval in your own code that issues the refund.